**Claude Managed Agents sandboxes outside GKE and EKS**

A Kubernetes cluster from any other source than GKE or EKS can still host Claude Managed Agents sandboxes. Its network plugin (CNI) must enforce NetworkPolicy, and the upstream Agent Sandbox controller must be installed. The operator also supplies a RuntimeClass, and gVisor is not the only choice, because another sandboxed runtime is accepted. The name of that RuntimeClass is written in the settings file of the `cma-sandboxes` chart under `runtimeClass.name`.